A chat titled with two languages, such as "English and French," shows up in a Claude user's chats after an in-person translated conversation finishes. Four actions work on it: reading, sharing, renaming, and deleting. Sending a new message in that chat is not possible. A chat like this is the saved result of live translation, the shared-phone beta for Pro, Max, and Ultra plans in Claude for Android and Claude for iOS (iPhone only).